**Code review: approval handling for subagents under `auto` (Managed Agents, Python)**

The change under review handles tool approvals for a Claude Managed Agents multiagent session (beta, `managed-agents-2026-04-01`), in which a coordinator on the primary thread delegates to subagents in their own threads. Tools use the `auto` permission policy. The handler runs for each tool-use event on the session stream; `approve()` is our function and `confirmed` is a set of IDs already answered.

```python
if event.evaluated_permission == "ask" and event.id not in confirmed:
    confirmation = {
        "type": "user.tool_confirmation",
        "tool_use_id": event.id,
        "result": "allow" if approve(event) else "deny",
    }
    client.beta.sessions.events.send(session.id, events=[confirmation])
    confirmed.add(event.id)
```

**Comment 1.** The handler is correct for calls that pause for approval. The description, though, says this stream shows every refused call. Subagent calls denied by the server under `auto` never get cross-posted here. Their events and error tool results live only on the subagent's thread stream, and the subagent carries on working. Read those streams if we want a denial log.

**Comment 2.** The plan has the coordinator tell each subagent what the user permits. Coordinator-to-subagent messages are not treated as our intent, and neither is anything else in a subagent thread, where our client posts no messages. State what we want on the primary thread, in `user.message` text or in the description of a `user.define_outcome` event. Nothing else counts as intent.

**Comment 3.** Please remove the claim that other session text cannot affect permissions. The server can read it, and it may influence the outcome, including toward an allow.